**Q: So AI models flatter and ramble a bit. When does that actually hurt me?**

Claude Academy's course on AI capabilities and limitations points to a different situation for each habit. Sycophancy, the pull toward validating your framing, is most likely to cost you anywhere you are hoping for honest feedback, such as asking for a review of a strategy. Verbosity, the default toward long answers, is most likely to cost you anywhere you need concision under time pressure. To see how each affects your work, compare responses with and without "I want you to genuinely disagree with me if you think I'm wrong." for feedback, and with and without "Answer in one sentence." for length.